A Model Context Protocol (MCP) server that the internet can already reach calls for a direct connection to Claude. The choices are a custom connector in claude.ai, the MCP connector of the Messages API, and the MCP connector of Claude Managed Agents. Only when the server is private, or can't take inbound traffic from Anthropic's IP addresses, do you turn to an MCP tunnel (research preview on Claude Platform, available in Claude Enterprise).